A team with Mac, Linux and WSL (Windows Subsystem for Linux) users can share one install line for the Claude API's sign-in tool, because this command works in all three environments:

```bash
curl -fsSL https://platform.claude.com/install/ant.sh | sh
```

It installs the `ant` CLI. Those on macOS have an alternative in Homebrew, where `brew install anthropics/tap/ant` installs the same tool.